**Briefing: listing the members of a group in the Claude Compliance API**

The Claude Compliance API has an endpoint named List Compliance Group Members, which lists the members of one group. Anthropic documents it on the Claude platform's API reference page titled "Members", at https://platform.claude.com/docs/en/api/compliance/groups/members.

*The request.* The endpoint uses the HTTP method GET and this path:

```
GET /v1/compliance/groups/{group_id}/members
```

The braces around `group_id` mark it as a path parameter, a variable part of the URL that the caller fills in before sending the request. Its value identifies the group whose members are listed. The other segments, `/v1/compliance/groups/` before the parameter and `/members` after it, stay the same on every call.

*The response object.* The reference defines an object called `MemberListResponse` for this endpoint, under the heading "Member List Response". Its description reads: "Group member for compliance responses." A `MemberListResponse` therefore represents a member of a group, in the form that compliance responses use.

*How the two fit together.* The path selects a group through `group_id`, and `MemberListResponse` is the object that stands for a member of a group. An engineer reading client code for the Claude Compliance API can match a GET call ending in `/members` under `/v1/compliance/groups/` to List Compliance Group Members, and can match the name `MemberListResponse` to a group member.